**Stopping one MCP user from reusing another user's state**

An attacker can be properly authenticated and still submit state that a server originally sent to someone else. To block this replaying or hijacking, an MCP server whose state includes user-specific data is required to tie that data cryptographically to the original user. It is also required to confirm that the state a client returns is associated with whoever is currently authenticated. Both are MUST-level rules in Model Context Protocol proposal SEP-2322 (Multi Round-Trip Requests, created 2026-02-03, status Final), covering the `requestState` field that passes through the client between round trips.